A config validator for a patent-search assistant rejects any model ID that is not on its allowlist, and the developer must fill in the Opus entries before the assistant can run autonomously. Claude Managed Agents (beta) supports seven Opus models: `claude-opus-5-6`, `claude-opus-5-5`, `claude-opus-5`, `claude-opus-4-8`, `claude-opus-4-7`, `claude-opus-4-6` and `claude-opus-4-5-20251101`. Only the last carries a date suffix, which is part of the listed ID. The model belongs to the agent, the object that defines the model, system prompt and tools, so the chosen ID is passed at creation. In the Python SDK:

```python
from anthropic import Anthropic

client = Anthropic()

agent = client.beta.agents.create(
    name="Patent Search Assistant",
    model="claude-opus-5-6",
    system="You help summarize patent search results.",
    tools=[{"type": "agent_toolset_20260401"}],
)
```